**Is there a special "resume" endpoint for handing data back to code that Claude is running on the Claude API?**

Resuming uses another ordinary Messages request. In programmatic tool calling, Claude's script runs in a code execution container (tool version `code_execution_20260120` or later) and calls your tools. When the API pauses on one of those calls, you send the whole conversation again, in three parts:

1. The original user message.
2. The assistant message from the paused response, keeping its `text`, `server_tool_use` and `tool_use` blocks, with the `caller` field on the `tool_use` block.
3. A new user message that carries your `tool_result`.

Include the paused response's `container` ID and the original `tools` array too. Reply quickly: the pending call times out about 4 minutes after Claude's code makes it.